Tool search pays on the Claude API only when tool schemas are large enough, and other cost levers have similar preconditions. Context editing and compaction need loops that run long enough, while code execution needs numeric work to do. The workload in the worked example of Anthropic's cookbook had small schemas, short loops and no numeric work, so most levers did not earn a place. The ones that came closest on cost each gave back a correct answer.